Release notes for a smart-thermostat company are assembled by an internal Go tool, and the maintainer wants Claude to turn commit messages into readable paragraphs. The build machines already hold AWS credentials, so he would rather use those than introduce another kind of secret.

Claude Platform on AWS, which Anthropic operates, authenticates with SigV4 and resolves AWS credentials through the standard precedence chain. Go support is an `aws` package inside the main SDK module, so one install command covers it:

```bash
go get github.com/anthropics/anthropic-sdk-go/v2
```

```go
import anthropicaws "github.com/anthropics/anthropic-sdk-go/v2/aws"
```

The client is constructed from a context and a config value:

```go
anthropicaws.NewClient(ctx, anthropicaws.ClientConfig{})
```

With the config left empty, the tool's environment has to supply `AWS_REGION` and `ANTHROPIC_AWS_WORKSPACE_ID`, since neither value has a default. Requests then name models by their bare first-party IDs, such as `claude-opus-5-6`, with no `anthropic.` prefix.